**Can Claude register itself dynamically with our auth server for auto-connect over an MCP tunnel?**

Dynamic Client Registration isn't supported for Enterprise Managed Auth, the auto-connect feature on Claude Team and Enterprise plans that skips the OAuth consent screen for an organization's users. You need to register a client for Claude another way.

With a server behind an MCP tunnel, you have two choices. You can accept Claude's Client ID Metadata Document, in which case the document's URL serves as the client ID and your authorization server must be able to reach `claude.ai` over outbound HTTPS. Alternatively, create a client on your authorization server for the administrator to enter as **Your own OAuth client**.